A novelist drafts chapters with Claude Fable 5.2 in the Claude apps. After learning that her prompts are kept for a while, she wonders what kind of check is applied to them by default.

Claude Fable 5.2 is a Covered Model, which is Anthropic's designation for Claude models whose capabilities warrant additional safeguards. For these models, prompts and completions are retained for at least 30 days by default, and the default review is automated: retained data is assessed by automated safety systems designed to flag harmful content.

The review works on retained data because some forms of misuse only become detectable across many requests. The same policy applies to every Covered Model on every platform where it is available. For the wider picture of how Anthropic uses inputs and outputs on consumer plans, she can read the Consumers collection in Anthropic's Privacy Center.